Reviewing a coding agent's design, a security engineer notices that the model's generated code and the team's access tokens share a single container. She asks what an attacker could do with that.

Anthropic's Applied AI team describes the risk directly: when everything runs in one container, the code Claude generates sits right next to the credentials, so a prompt injection could lead the model to leak a token by convincing it to read its own environment. Robust guardrails within the same container can protect against this. The team says, however, that decoupling the architecture enables a much more secure approach, because credentials are kept out of the sandbox entirely.

Claude Managed Agents is built that way. The harness that calls Claude runs separately from the sandbox where code executes, and tokens live in a separate vault.